# Design note: session behavior of in-app AWS sign-in

In-app AWS sign-in lets users of Claude Desktop on 3P reach Claude models on Amazon Bedrock by signing in through IAM Identity Center from inside the app. Administrators enable it with the four `inferenceBedrockSso*` keys, and it needs no AWS CLI.

**First launch.** The user sees a **Sign in with AWS** page and approves the request in the browser. The app then closes the page.

**Where the browser step runs.** The flow runs on the host, outside the sandbox. As a result it uses the identity-provider session the user already has, along with any security keys or passkeys configured on the device.

**How long a sign-in lasts.** The length is controlled in AWS. The **AWS access portal session duration** setting, found at IAM Identity Center → **Settings** → **Authentication**, decides how long users remain signed in across app restarts. The access portal session defaults to 8 hours and can be configured up to 90 days. When it expires, Claude Desktop prompts in-app, and the user doesn't open a terminal.

**Ending a session early.** A long duration doesn't remove the administrator's ability to require a new sign-in. Suppose the duration is set to 90 days and one user should authenticate again today. Deleting that user's active session in the IAM Identity Center console forces the sign-in sooner.